Your app asked Claude for a matplotlib chart named output.png and now needs the image itself. Files that Claude saved to its output directory are reported by ID in the code execution tool's result, and the Files API turns each ID into a local file. This Anthropic Python SDK helper takes the client and the Messages API response:

```python
def save_outputs(client, response):
    file_ids = [
        block.file_id
        for item in response.content
        if item.type == "bash_code_execution_tool_result"
        and item.content.type == "bash_code_execution_result"
        for block in item.content.content
    ]
    for file_id in file_ids:
        client.files.download(file_id).write_to_file(
            client.files.retrieve_metadata(file_id).filename
        )
```

The IDs come from `item.content.content` in `bash_code_execution_tool_result` blocks.